# Glossary: permission verbs beyond create, get, list and delete

Permissions for Claude Models on Google Cloud (Anthropic managed) are written as `resource.verb`. Google Cloud IAM requires one permission per API route and answers with HTTP 403 when the caller lacks it. Every permission defined below belongs to `roles/claude.user` and `roles/claude.admin`, and none belongs to `roles/claude.viewer`.

**`environments.processWork`.** This permission covers what a self-hosted sandbox worker does with an environment's work items. It authorizes five actions:

```
GET  /v1/environments/{environment_id}/work/poll
POST /v1/environments/{environment_id}/work/{work_id}
POST /v1/environments/{environment_id}/work/{work_id}/ack
POST /v1/environments/{environment_id}/work/{work_id}/heartbeat
POST /v1/environments/{environment_id}/work/{work_id}/stop
```

In order, these routes poll for work, update an item, acknowledge it, send a heartbeat for it and stop it.

**`environments.update`.** A single route sits behind this permission: `POST /v1/environments/{environment_id}`. It is separate from `environments.processWork` and doesn't reach work items, so updating a work item requires `environments.processWork`.

**`sessions.archive`.** Besides archiving a session, this permission archives a thread through `POST /v1/sessions/{session_id}/threads/{thread_id}/archive`. Threads have no permissions of their own. Listing threads, reading one, and reading its `/events` or `/stream` route all fall under `sessions.get`.

**`vaults.archive`.** Two targets share this permission. It archives a whole vault with `POST /v1/vaults/{vault_id}/archive`, and it archives one credential in a vault with `POST /v1/vaults/{vault_id}/credentials/{credential_id}/archive`.

**`vaults.verify`.** Checking a stored MCP OAuth credential requires this permission. Its one route is `POST /v1/vaults/{vault_id}/credentials/{credential_id}/mcp_oauth_validate`.

Some of these routes might not be available to every organization.